"The Thinking Lever" is a session from Code with Claude, and its description opens with a claim about what developers now have to decide. According to that description, adaptive thinking and effort controls give developers a new decision to make, namely how much Claude should reason for a given task. The amount of reasoning is framed there as something the developer chooses, and the choice is tied to the particular task at hand.